Henrik looks after the build pipelines at a small furniture retailer and wants every automated Claude run stopped after half an hour. His old workflow set that limit among the action's own options, and he is checking whether it belongs there after the upgrade.

It moves up a level. In Claude Code Action v1.0, the `timeout_minutes` input is deprecated and replaced by GitHub Actions' own `timeout-minutes`, which is configured at the job level instead of as an input of the action. The name also changes from an underscore to a hyphen. Henrik deletes `timeout_minutes: 30` from the step's `with:` block and writes the limit on the job, as the migration guide shows:

```yaml
jobs:
  claude-task:
    runs-on: ubuntu-latest
    timeout-minutes: 30 # Moved to job level
    steps:
      - uses: anthropics/claude-code-action@v1
        with:
          anthropic_api_key: ${{ secrets.ANTHROPIC_API_KEY }}
```